An auditor notices that Claude opens web pages during his Cowork tasks in Claude Desktop without checking first. He likes to see each page before it shapes a report, and has been rereading task histories afterward.

That behavior is the Claude for Government default. **Require approval for each fetch** is off, so fetches in Chat and Cowork run without asking, and Code sessions follow Claude Code's usual permission rules. He has two routes. On Claude Desktop 5.11492.0 or later, he can set **Web fetch**, the tool that retrieves web pages, to Always ask or Blocked for himself. Alternatively, a tenant administrator or organization owner can turn on **Require approval for each fetch** under **Integrations** on the admin portal's **Config** page. Approval is then required each time Claude uses web fetch, in both Claude Desktop and Claude Code.